An IT lead at a design agency has been reminding staff in chat to pick the company's Claude Code cloud setup, and people keep forgetting. As an Owner on a Team plan (Enterprise works too), she can enforce it by turning off personal environments, the Anthropic-hosted environments that belong to individuals.

1. Open **Organization settings > Cloud environments** and add or edit a shared environment. A self-hosted environment also works, if those are available to the organization.
2. Go to **Organization settings > Claude Code** and choose that environment in the **Default environment** list. This step is mandatory, since personal environments can't be switched off until the organization has a default.
3. Return to **Organization settings > Cloud environments** and switch off **Allow members to create personal environments**.

The change may need a few minutes to take hold. She should have staff push their work beforehand, because running personal sessions lose file access once idle.